**Creating and retiring Claude Platform workspaces from code**

*We spin up a workspace for each new project and it's getting tedious by hand. Can I script that on Claude Platform, including adding teammates and cleaning up when a project ends?*

Yes, each of those steps is available via API. Claude Platform lets you create workspaces, list them and archive them programmatically, and workspace members can be managed via API as well. A project script could create the workspace at kickoff, manage its members as the team changes, list workspaces to see what exists, and archive the workspace when the project is over. The term to search for at cleanup time is "archive". Workspaces fall under organization management, the area of the Admin API, and the Workspaces page on platform.claude.com has the details.